**Which subscription gives an organization GitHub pull request agents**

An organization that wants agents to carry a GitHub pull request through review, fixes, and an approval decision needs a Team or Enterprise plan. Those two plans are the ones that this agent set serves. The set is called Claude Ship, and its members are Code Review, PR Steward, and Claude Approvals. What finally merges still depends on the organization's settings and its GitHub branch rules.